# Reference card: placing text in a Claude eval's output

An eval of a Claude app produces many small pieces of text: labels, notes, definitions, reasoning. In the `/claude-api build-eval` layout each kind has its own slot. `results.jsonl` holds one row per case, `_state.json` (under `.claude/hillclimb/<flow>/`) configures the report, and `traces/<id>_rep<k>.json` stores a case's conversation.

| Text | Slot | Notes |
|---|---|---|
| Case identifier and input | `prompt_id`, `prompt` on the row | `prompt` is the full text |
| Main category, such as "refunds" | `tags[0]` | Section header in the eval table |
| Short reading aids, such as "hard" or "German" | later `tags` entries | Chips beside the prompt in eval and transcript views |
| Provenance IDs, raw annotator notes | `meta` | Carried through, never rendered |
| A judge's rubric text | `explanation: {metric_id: str}` | Optional sibling of `grade` |
| A metric's display name | `label` in `_state.json` | At most 14 characters |
| A metric's units, qualifiers, definition | `metrics.md` | Keeps the label short |
| Extended thinking | `thinking` on a trace turn | The assistant or `tool_call` turn it preceded |
| Tool name and arguments | `name` and `content` of a `tool_call` turn | Arguments pretty-printed |
| Tool output | `content` of a `tool_result` turn | A separate entry from the call |

Three rows deserve a remark. `tags` is ordered, so swapping its first two entries regroups the whole table. The label limit exists because the full viewer's legend is narrow and ends a long label with an ellipsis. And `explanation` is separate because `grade` accepts only a bool, a number or a `{metric_id: number}` dict. Trace turns also allow the roles `system`, `user` and `assistant`, plus an optional `attachments` field.